**Design note: a monthly job that reports spend by cost code**

This job reads the Usage and Cost Analytics API on Claude Platform and groups spend by project tag, a beta capability that uses the header `analytics-usage-cost-2026-08-24`. The company has one parent organization and several child organizations, and it stores cost codes as values of a project tag.

**Keys.** The job runs once per child organization with that child's Analytics API key. Grouping or filtering by project tag with the parent organization's key would return a `400` error.

**Filter size.** One child tracks 45 cost codes. Filtering by more than 20 tag values in total in one request returns a `400` error, so the job sends three requests with 20, 20 and 5 values.

**Grouping errors.** Limits exist on grouping by project or project tag, and breaking one also yields `400`. The job logs the full error message, since the message states the limit that the request must be changed to fit.

**Consistency.** The job records `data_refreshed_at` from each response, where it sits beside `data`. When a grouped report and its total, which is the same request without group-by values, carry different timestamps, a refresh happened between them and both are sent again.

**Pagination.** The job doesn't treat equal timestamps across pages as proof of stable data. Each page repeats the first page's timestamp, and results can still change between pages. If timestamps match and every page was read but the rows miss the total by more than rounding, both requests are repeated.